**Q: I've got my app running on localhost and want the agent to find and fix accessibility problems until there are none left. Which part of the Axe Accessibility plugin handles that?**

The mcp-audit skill in Deque's Axe Accessibility plugin is the one meant for this. Its description in the Claude marketplace says it should be used when you ask to "audit accessibility", "fix all a11y issues on this page", "run the accessibility loop", "remediate accessibility until clean" or "scan and fix localhost". The term a11y is shorthand for accessibility. The last two phrases match your case closely, since you want a local page scanned and remediated until it comes back clean.